**Q: A user double-clicked send, and our second Claude API call came back with `thread_continue_in_flight`. What's the correct recovery?**

This HTTP 400 code from the Messages API (`POST /v1/messages`) means another request is still continuing from the same `previous_message_id`, the field that names the response a Thread turn continues. You have two options.

The first is to wait for the other request to complete and then continue from its response `id`. Don't reuse the old ID afterwards, because each response can be continued only once, and naming an already continued one returns `thread_already_continued`.

The second is to replay the full conversation with this field in the request body:

```json
{"thread": {"type": "create"}}
```